To get an automation running from a Claude chat, a person explains in everyday language what should happen, for instance that a form submission should add a Google Sheets row and email the team. Claude does the building and the testing, and switching it on waits for that person's approval. This describe, build, test and approve sequence is how the Zapier connector in the Claude marketplace creates Zaps, Zapier's automations.